**Troubleshooting: the Claude Console email login doesn't work**

These entries apply when you have asked the Claude Console to send you a login link by email.

**Expected behavior.** If you click the emailed link on the same device that requested it, you are redirected automatically to your logged-in Console account.

**Symptom: a code appears instead of the Console.** You opened the email on a different device from the one that made the request, such as a phone after starting in a web browser. The email still shows a "Sign in to Claude Console" button, but clicking it there generates a verification code. Enter that code on the original device, the one where you requested the email.

**Symptom: no email arrives.** Work through these checks:

- Look in your spam and junk folders for messages from @mail.anthropic.com.
- Check the emails that your server has quarantined.
- Whitelist @mail.anthropic.com in your email settings.
- Wait a few minutes and try logging in again.

If your address is a business, government, or .edu address, you may need to ask your IT department to adjust email security settings.

**Symptom: the email arrives, but the link or code doesn't log you in.** Write down the error message that you see. Then visit the Claude status page to look for known service disruptions or maintenance activities. When the status page shows an ongoing system-wide incident, it's best to wait until service is restored before you troubleshoot further.